The Skills API, with its `/v1/skills` endpoints, was the upload path for custom Skills when Agent Skills launched in beta on October 16, 2025. A Skill is an organized folder of instructions, scripts, and resources that Claude loads dynamically. Custom Skills were the ones developers supplied themselves, to package domain expertise and organizational workflows. They required the code execution tool to be enabled.